The `/ip-legal:clearance` skill, part of Anthropic's claude-for-legal repository, makes two statements about cross-language trademark conflicts. It says that the EU's foreign-equivalents doctrine treats a translation of a mark as the same mark for confusion purposes. It also says that phonetic equivalence across scripts is a recognized basis for conflict. The skill gives these points alongside its instruction to check translation equivalents and transliterations whenever non-English-speaking jurisdictions are part of the clearance.